# Questions and answers: effort and ultracode in `applyFlagSettings()`

These answers cover the TypeScript Agent SDK's `Query` method `applyFlagSettings()`, which changes settings on a running session in streaming input mode.

**How do I request `xhigh` effort with ultracode on?**
The value `effortLevel: "ultracode"` means exactly that, but the TypeScript declaration doesn't include it. Pass both keys for the same result:

```typescript
await q.applyFlagSettings({ ultracode: true, effortLevel: "xhigh" });
```

The `"ultracode"` value requires Claude Code v2.1.203 or later, and the `effortLevel` key in a settings file doesn't accept it.

**What if I pass only the `ultracode` key?**
Ultracode turns on at the session's current effort level. Before Claude Code v2.1.284, the key alone also set the level to `xhigh`.

**When does a new `effortLevel` start?**
It starts with Claude Code's next call to the model. Where changing effort keeps the prompt cache, as on Claude Opus 5.5 with an API key or a Claude subscription, expect it on the next turn.

**Can managed settings outrank the level I pass?**
No. Values generally go to the flag-settings layer, the programmatic options tier, merged over what the inline `settings` option of `query()` set at startup. `effortLevel` is an exception, and the level passed replaces one from `--effort` or from settings, including managed settings.

**Does `null` restore my startup values?**
It doesn't for these two keys. `effortLevel: null` goes to the model's default effort level, not to the `effort` option of `query()` or a settings-file level. `ultracode: null` switches ultracode off just as `false` does and keeps the current effort level, so include `effortLevel` in the same call to change both.